A contributor asks Viktor, who runs a Model Context Protocol (MCP) working group, to "just approve" her specification change so that her team can start building on it. Viktor likes the proposal and wonders how far his role reaches.

He cannot grant that approval through his role. The authority of an MCP group Lead covers group operations, such as running meetings, setting agendas and keeping the charter current. It does not cover specification approval. What a working group Lead may do is sponsor Specification Enhancement Proposals (SEPs) that fall within the group's scope. If the contributor's change is inside that scope, Viktor may sponsor it as a SEP. He should tell her that his sponsorship is not approval of the specification change.